**If I ask an MCP server for several kinds of notifications, can I assume I'll get all of them once it acknowledges?**

Don't assume that; read the acknowledgment. In Model Context Protocol (MCP) version 2026-07-28, the `notifications` field of the `notifications/subscriptions/acknowledged` message shows the subset of your requested filter that the server agreed to honor. Notification types the server doesn't support are left out of it.

Here a server has accepted tool list changes for subscription 4:

```json
{
  "jsonrpc": "2.0",
  "method": "notifications/subscriptions/acknowledged",
  "params": {
    "_meta": {
      "io.modelcontextprotocol/subscriptionId": 4
    },
    "notifications": {
      "toolsListChanged": true
    }
  }
}
```

Compare this field with the filter you sent in `subscriptions/listen`. A type you requested that is missing here is one the server did not agree to honor. Even the accepted types are delivered on a best-effort basis.